Pairing answers with inputs by counting looks harmless: the first reply goes to the first row, the second to the second. A developer on a language-learning flashcard site does exactly that after sending Claude a group of vocabulary words from PHP, and learners then see example sentences attached to the wrong words.

Message Batches API results arrive in any order, so an entry's position in the output of `resultsStream()` says nothing dependable about which request produced it. In the Claude PHP SDK the link is the ID given to each request at submission, such as `'req-1'` or `'req-2'`, which returns as `$entry->customID`.

```php
$words = ['req-1' => 'Apfel', 'req-2' => 'Brücke'];

foreach ($client->messages->batches->resultsStream($batch->id) as $entry) {
    if ($entry->result->type === 'succeeded') {
        saveCard($words[$entry->customID], $entry->result->message);
    }
}
```

Here `saveCard()` is the site's own function. When submitting, the key is written `customID` or `custom_id`, never `customId`.